A `stop_reason` of `pause_turn` is allowed through by the per-turn check in a streaming loop over the Claude TypeScript SDK's beta tool runner. For a turn that carries a tool call, the loop stops on every value except `tool_use` and `pause_turn`, so a paused turn is not handled as a truncated one. Starting with `@anthropic-ai/sdk` 0.121.0, the runner resumes the paused turn by itself.

```typescript
if (hasToolUse && message.stop_reason !== "tool_use" && message.stop_reason !== "pause_turn") {
  throw new Error(`tool input cut off by ${message.stop_reason}`);
}
// pause_turn passes; from 0.121.0 the runner resumes it
```